To obtain transcripts of Claude Cowork sessions, an enterprise organization uses the Compliance API. Claude Cowork brings Claude's agentic capabilities to Claude.ai and the Claude Desktop app for multi-step knowledge work. A team starting its security review might expect the audit logs to capture this work, but they cover only their listed events, and Cowork activity is absent from them. The review should name the Compliance API as the route to session transcripts.